An archived Workspace will be missing from a plain listing of an organization's Workspaces on the Claude API. The beta List Workspaces call, `GET /v1/organizations/workspaces`, hides archived entries unless the caller asks for them. A script that needs both archived and unarchived Workspaces has to opt in by setting a boolean query parameter to `true`. That parameter is `include_archived`, which is optional and `false` when left unset.